**The three oncall figures in claude-tag-oncall**

Anthropic's claude-tag-oncall plugin, published in the GitHub repository anthropics/claude-tag-plugins, includes a file called `references/charts.md`. It sets fixed shapes for three figures that oncall work repeatedly needs. The time chart shows where the wall-clock time of one thing with an id went and delivers a stalled / slowed-down / just-long verdict. The volume graph plots one metric over time as a rate, with the incident window and the threshold marked. The ingress/egress graph sets traffic in against traffic out for each boundary and breaks the change down by source→destination. The file defines shapes only, and the data comes from whatever the session can read.

The premise is stated directly: "A chart in an incident thread is evidence, not decoration." Fixed shapes give every incident the same readable pictures. Ordinary charts still take their form and colour from the built-in `dataviz` skill, but for these three shapes the charts file wins wherever the two differ. Whether, where and how a figure posts remains a decision for the rules of the skill that loaded the file, such as the "Only what's important" test in `incident-investigate`.

The time chart applies to a single subject with an id and a timeline: a job, a build, a deploy, a stuck pipeline or one slow request. Its answer has a verdict and three kinds of chart, namely an overview, zooms, and a closing breakdown of where the time went.

Claude is instructed to render everything itself. It fetches the data with the tools the session holds, draws with a plotting library such as matplotlib, saves a PNG and uploads the file. Multiple images share a single file-upload call, never one call each. Chart source is never pasted, since Slack renders none of it.